A helper function that stamps the same options onto every tool in a Claude API request can break the request once computer use or browser use is added. Strict tool use, example inputs and programmatic tool calling each produce an `invalid_request_error` on those client toolset entries. Have the helper skip `computer_toolset_20260801` and `browser_toolset_20260801` when it adds `strict: true`, `input_examples`, or a code execution caller in `allowed_callers`.